**Closing an application span in the right order**

Once your PHP code has activated an OpenTelemetry span around a Claude API request, it needs to release the scope and finish the span even if the request fails. Wrap the Anthropic PHP SDK call, such as the beta method `$client->beta->sessions->events->send(...)`, in `try`, and close things in `finally`. The scope is released first with `$scope->detach()`; the span is finished after that with `$span->end()`.

```php
$span = $tracer->spanBuilder('summarize_issues')->startSpan();
$scope = $span->activate();

try {
    $client->beta->sessions->events->send($session->id, events: $events);
} finally {
    $scope->detach();
    $span->end();
}
```